A frontend developer wants her terminal coding agent, Claude Code, to work with the web app that she has open in her browser. The two won't link up, even though each seems fine when used alone.

The piece that joins them is the Claude in Chrome extension, available on Pro, Max, Ultra, Team, and Enterprise plans. When the extension isn't connecting, the place to begin is the extension itself: restart it or update it. That first step is the same whether the failed connection is to Claude Code or to the Claude Desktop app. Since her problem is with Claude Code, she has a second step as well, which is to restart or update Claude Code.